A Claude Cowork project created from the procurement folder keeps a team's fallback positions and standard contract terms attached for every vendor renewal. Each individual renewal uses a working folder, such as `Procurement / Northwind-renewal-2026`, with the current agreement, the renewal proposal, the usage export, and comparable quotes. The project is what holds the standing negotiation context from one renewal to the next.